**My plugin has a script that reads helpers from `../shared`. It works in my repo, but after people install the plugin from our marketplace in Claude Code, the files are missing. What happened to them?**

They were never copied. Unless a marketplace plugin qualifies for in-place loading, Claude Code copies it at install into `cache/<marketplace>/<plugin>/<version>/` under the plugins root, which is `~/.claude/plugins` by default, and loads that copy. Only the plugin's own directory is included, so a script that reaches above the plugin root to `../shared` finds nothing there.

The marketplace plugins that load in place are relative-path plugins in a marketplace added from a local path and `command`-source plugins in link mode. For a copied plugin, keep the files your scripts read inside the plugin directory.